The administrator of a publishing house's Claude API account is setting up a small tool that looks up records of messages Anthropic flagged and sent to the company. Before handing a credential to the engineer, she has to decide what kind of key to supply and which permission it needs.

Those records are compliance review cases, and the tool reads them one at a time through the beta Get Review Case endpoint, `GET /v1/compliance/review/cases/{case_id}`. The credential that can call this endpoint is an Admin API key that has the `read:compliance_review_cases` scope, so the administrator supplies a key of that type carrying that scope.

The engineer passes the key as a bearer token in the request:

```bash
-H "Authorization: Bearer $ANTHROPIC_API_KEY"
```

One caution for testing: if the key can't reach a given case, the endpoint returns the same 404 as for a case that doesn't exist.